At a game studio, the build engineer decides that Claude should stop committing to the engine repository before a release and only read it. She adds the repository to the read-only list, and the update is refused with status `400`.

Her request went to the Claude Tag API (beta, Claude Enterprise organizations only) and changed a Bundle, the set of repositories, plugins, credentials and other settings that Claude works with. The error code is `repository_writable`. It appears when a request carries only `read_only_repositories` while an added entry names a repository that the Bundle grants write access to. Java and PHP call that field `readOnlyRepositories`; C# and Go call it `ReadOnlyRepositories`.

To make the engine repository read-only, she sends both lists, including `repositories`, the write access list. To leave write access in place, she removes the entries reported in `error.details.repositories`.